A cloud cost engineer at an insurance company already tracks the firm's spending in one reporting tool and doesn't want to open a separate dashboard for Claude. The Claude Enterprise Analytics API is built for his case. It provides usage and cost data programmatically, so finance and IT teams can bring the data into tools they already run.

Anthropic names Datadog Cloud Cost Management and CloudZero as examples of such tools. Once the data is there, Claude usage and cost can be seen alongside the rest of the company's cloud and AI spend. Results can be filtered four ways: by date range, team, product or model. To report last quarter's cost for the claims team, for instance, he would filter by that date range and that team.